**Who did what, and where the agent stops**

A pipeline log can show separately what Claude Code did and what the engineer who started the run did, because non-interactive runs act under the agent's own identity. The agent's reach is also bounded: its code lands as PRs under branch protection, its permissions are tiered by environment, and a hook blocks production releases until a named release manager signs off. These controls enforce the AI-native SDLC playbook's governing rule that the agent works up to the production gate but never past it.